A startup founder reads that his regulatory tool will frame its outputs as research and pause before consequential steps. He assumes this is fine print meant to protect the maker.

The cold-start-interview skill of the `regulatory-legal` plugin, published in the anthropics/claude-for-legal repository, presents it differently. The message that it gives Claude for non-lawyers says, "This isn't a disclaimer." It describes the safeguards as the plugin knowing the difference between two things. One is what it is good at: research, organization and structure. The other is licensed legal judgment about the user's specific situation, which the skill says a tool can't give.

The skill also makes a cost argument to the founder: "A few hours of a lawyer's time at the right moment is usually cheaper than the mistake."